**Q: I gave our IT team Identity & Access on their Claude Enterprise custom role, so I figured the whole Organization and access page was theirs. Why can't they change the organization-wide system prompt?**

That permission, whether View or Manage, unlocks only part of the Organization and access page. The sections it opens are:

- Single sign-on (SSO/SAML, group mappings, provisioning)
- Verified domains and domain memberships
- IP allowlist
- Session settings
- Restrict organization creation
- Organization merger requests

The remaining sections still require the Owner role. Those include the organization name, the default capability settings, and the organization-wide system prompt your team was trying to edit. Raising Identity & Access from View to Manage gives write access to the unlocked sections, but it doesn't add the Owner sections.